Nadia writes grant applications and has around twenty workspaces in Claude, but she opens the same two every morning. She has been keeping browser bookmarks for them.

Pinning a Claude project gives her quick access from the projects and chats list that appears when she hovers over the left side of her account. It can be done from two places.

On the Projects page, she finds the project, clicks the three dots ("..." button) in its upper right corner and selects "Pin." If the project is already open, she clicks the pin icon in the upper right corner instead.

The project then appears among her pinned items in the left side panel. She repeats the step for the second application and deletes the bookmarks.